Before a quarterly dependency bump, a developer at a solar-panel installer reviews a script that opens a ticket whenever a company Claude plugin's scan reason equals `credential-exposure`. The script still works, so it looks safe to upgrade.

It needs a closer look. The Plugins API went out of beta on December 14, 2026, and the spelling of `content_scan.reason` then depended on the `ce-plugins-2026-09-01` beta header. SDK and `ant` CLI releases that sent the header kept receiving hyphenated values. Requests without it got underscores, such as `credential_exposure`. An exact match on the hyphenated string would stop matching once the header is gone.

Check every comparison on these values before upgrading the SDK or the CLI. Normalizing the string handles both spellings, as in this Python function:

```python
def is_credential_exposure(reason: str) -> bool:
    return reason.replace("-", "_") == "credential_exposure"
```